Eight lines is the most that the weekday Slack brief may run under the template settings of Anthropic's daily-brief quickstart for Claude Managed Agents. The same settings rule out a count as an item in the brief. They also tell the agent to mention nobody, so names are to be written as plain text. The first two rules come from the Length heading of `preferences.example.md`, and the rule about names comes from its Mentions heading.